**Q: I like tidy migrations, so my plan for swapping the S3 bucket on our Enterprise Frontier Safeguards workspace is to remove the old bucket, save, and then add the new one. Any problem with that order?**

Yes, that order has a gap. If you take the old bucket off the workspace first, new Sealed Safety Data can go to Anthropic-managed storage instead of a bucket you own.

With customer-owned storage in Enterprise Frontier Safeguards (EFS, in beta), replace the bucket in a single step. After the new bucket is created and connected, select it directly under **Sealed Safety Data storage** in the Claude Console while the old one is still set, then save. There's no removal step on the workspace beforehand.